A developer whose commerce agent shows zero cache reads, who is asking why a turn is slow or expensive, or who is writing or reviewing prompt assembly has a dedicated guide in the anthropics/commerce-agents repository. It explains cache-stable request assembly in the reference agents: which text stays static in the system prompt, what changes per request, why the tool list is fixed, how the rolling breakpoint on the conversation works, which config fields end up as prompt bytes, and how to verify the result. That guide is the commerce-prompt-caching skill, shipped in the commerce-builder plugin for Claude Code.